# How to Build a Voice Profile for the Small Business Plugin

A voice profile, in Anthropic's Small Business plugin, is a written description of how a business owner writes, kept in `small-business/shared/voice-profile.md`. These steps follow the method that file lays out for Claude.

**Step 1: Gather the best material available.** The file ranks four kinds of input by quality:

1. The owner's sent mail to customers and prospects, 15 to 30 messages. The file says "Nothing else comes close."
2. Logged CRM emails and notes.
3. The owner's website, newsletter or social posts.
4. Three examples the owner pastes in and says they were happy with.

**Step 2: Stop and ask if nothing exists.** With no sample at all, Claude is told to say so plainly and request three emails the owner was happy with. Guessing is ruled out, because a guessed voice yields the generic copy the owner was trying to avoid, and the first draft is where trust is won or lost.

**Step 3: Extract ten traits.** Record the exact greeting; the exact sign-off, noting full name or first name only; sentence length; whether contractions appear; how often exclamation marks appear; directness, meaning whether the ask lands in line 2 or line 6; product language, or what the owner calls their own service; regionalisms and trade slang; formality, whether first names, titles or neither; and never-dos, the words and structures missing from every sample.

**Step 4: Check that the result can be imitated.** A summary like "friendly and professional" fails, since the file says it describes every business email ever written. The standard to meet is that anyone reading the profile could write as the owner.